**Agent Sandbox `v1beta1` migration: entry requirements**

`v1beta1` is the Agent Sandbox API version that replaces `v1alpha1` in GKE's automatic upgrades, and self-hosted Claude Managed Agents sandboxes have to follow it. The migration assumes five things:

- The Managed Agents server already runs the latest release.
- You hold that release's archive, and its images are pushed.
- Helm is either Helm 3, or Helm 4.1.1 or later.
- You have cluster administrator rights.
- Any automated sync, Argo CD's for instance, stays off until its source matches your changes.